# From budgets to effort: thinking in Claude Haiku 4.5 and Claude Haiku 5.5

Thinking is reasoning that a model does before answering, and the Messages API returns it in thinking blocks. The two Haiku versions differ in how thinking is requested, what is shown and what is retained.

## Requesting it

Claude Haiku 4.5 took a token allowance, as in `"thinking": {"type": "enabled", "budget_tokens": 8000}`. Claude Haiku 5.5 returns a 400 error for that value. It uses adaptive thinking, selected by sending `{"type": "adaptive"}` or by leaving `thinking` out, and `output_config.effort` determines how much the model thinks. A workload that had a small budget or no thinking on Claude Haiku 4.5 in order to save tokens maps to a lower effort level, where Claude Haiku 5.5 reasons less and can pass over thinking entirely when the request is simple.

## Seeing it

By default, a Claude Haiku 5.5 thinking block carries a `signature` and an empty `thinking` field. An application that showed summarized reasoning on Claude Haiku 4.5 gets it back by adding `display`:

```json
{
  "model": "claude-haiku-5-5",
  "max_tokens": 16000,
  "thinking": { "type": "adaptive", "display": "summarized" },
  "output_config": { "effort": "medium" },
  "messages": [{ "role": "user", "content": "Plan a three-stop delivery route." }]
}
```

## Carrying it forward

In a multi-turn conversation, Claude Haiku 4.5 holds on to the thinking blocks of the most recent turn only. Claude Haiku 5.5 also keeps those of earlier turns in context, so they add to the input tokens of later requests. The feature for dropping the older ones is thinking block clearing.